Handwritten expense receipts go into a bookkeeping tool built on Claude, and a spreadsheet file comes out. To review a failed test, the developer keeps two folders open beside the scores and matches filenames by eye.

The eval report from the claude-api skill's `/claude-api build-eval` workflow can show such artifacts inline. Images, screenshots and generated files are saved as sidecar files, meaning separate files stored alongside the eval output, and referenced through the structured `attachments` slot. Where the reference belongs depends on direction. An input is attached to the case's row in `results.jsonl`, the file with one JSON object per case. An output is attached to a turn in the case's transcript, `traces/<id>_rep<k>.json`.

For this tool, the receipt photo is referenced on the `results.jsonl` row, and the generated spreadsheet is referenced on the trace turn.